**Where can a streaming call fail?**

*Auditing error paths in a Rust service. For a streamed Claude API request, which points can return an error? I've only been thinking about the initial call.*

Count three. The Claude API Rust SDK's streaming pattern awaits at each of these steps, and each carries a `?`:

```rust
// 1. open the stream
let mut stream = client.messages().create_stream(params).accumulate().await?;
// 2. fetch each event
while let Some(event) = stream.try_next().await? {
    // handle event
}
// 3. get the complete message
let message = stream.final_message().await?;
```

A successful first step therefore doesn't settle the matter. The SDK doesn't retry a stream after it starts, and an API error in the middle of one arrives as `anthropic::StreamError::Event`, which has `kind()`.